**Self-test: predict what Claude Code does with each MCP server**

Claude Code blocks an MCP server that matches `deniedMcpServers` and otherwise compares it with `allowedMcpServers`. Decide whether each server loads before reading the answer.

**Policy A**

```json
{
  "allowedMcpServers": [
    { "serverName": "github" },
    { "serverCommand": ["npx", "-y", "@modelcontextprotocol/server-filesystem", "."] }
  ]
}
```

1. *An HTTP server named `github`.* It loads. No `serverUrl` entry is present, so the name is accepted.
2. *A stdio server named `github` running `["node", "server.js"]`.* It is blocked. A command entry exists, so local servers must match a listed command and the name is ignored.
3. *The `ide` server, with VS Code running.* It loads. This built-in server, which Claude Code connects to in a running VS Code or JetBrains IDE, skips the allowlist check. Claude in Chrome does the same in terminal sessions.
4. *The Slack servers of a Claude Tag session.* They load. The tools for reading the thread and posting replies need no entry.

**Policy B, in managed settings**

```json
{
  "allowedMcpServers": [ { "serverUrl": "https://*.example.com/*" } ],
  "deniedMcpServers": [ { "serverUrl": "https://staging.example.com/*" } ]
}
```

5. *An HTTP server at `https://staging.example.com/api`.* It is blocked. Both patterns match and the denylist takes precedence.
6. *An HTTP server at `https://staging.example.com:8443/api`.* It loads. The deny entry doesn't match on port 8443, and the wildcard allow pattern does.
7. *An HTTP server at `https://other.com/mcp`.* It is blocked, since it fits no allowlist pattern.